Enterprises that want to understand their cloud spending without manual analysis can ask questions in ordinary language and get answers in real time. Anthropic's case study describes one FinOps (cloud cost management) product that works this way, using Claude via the Claude Platform to give instant explanations of spending through conversation. The AI-powered platform comes from Pelanor, which the case study lists as a small company in the software industry, located in Europe.